On Monday morning a marketing coordinator sees almost no sales for Sunday. Either the weekend promotion failed or the numbers have not arrived yet, and he needs to know which before reporting.

A company skill built from the data-context-extractor skill's template, part of the data plugin in Anthropic's anthropics/knowledge-work-plugins repository, has a Data Freshness section for questions like this. It holds a table with the columns Table, Update Frequency and Typical Lag, one row per table, so the usual delay is on record. It also gives a query pattern for checking how fresh a table is:

```sql
SELECT MAX([DATE_COLUMN]) as latest_data FROM [TABLE]
```

With the sales table and its date column filled in, the query returns the most recent date present. The coordinator can compare that date with the listed update frequency and typical lag.